**Supported models for memory stores in self-hosted sandboxes**

Memory stores in Claude Managed Agents self-hosted sandboxes (beta, Claude API) support 20 models, grouped here by the family in the model ID:

- Fable: `claude-fable-5-2`, `claude-fable-5-1`, `claude-fable-5`
- Mythos: `claude-mythos-5-2`, `claude-mythos-5-1`, `claude-mythos-5`, `claude-mythos-preview`
- Opus: `claude-opus-5-6`, `claude-opus-5-5`, `claude-opus-5`, `claude-opus-4-8`, `claude-opus-4-7`, `claude-opus-4-6`, `claude-opus-4-5-20251101`
- Sonnet: `claude-sonnet-5-6`, `claude-sonnet-5-5`, `claude-sonnet-5`, `claude-sonnet-4-6`
- Haiku: `claude-haiku-5-5`, `claude-haiku-4-5-20251001`